An operations analyst has one large report covering many departments. She wants a search tool to return only the part about a given department, but treating the report as a single block means every match is the entire document.

Chunking, which means breaking a document into manageable pieces, solves this. It is the first of five steps in the retrieval-augmented generation (RAG) flow taught in the Claude Academy course "Claude with Google Cloud's Vertex AI". The course's Python example splits a report named `report.md` with its helper function:

```python
chunks = chunk_by_section(text)
```

The `text` variable holds the document, and `chunks` receives its logical sections, which can then be processed individually. In later steps each chunk is turned into an embedding (a numerical vector capturing its meaning) and stored, so a search returns particular parts of the report.